**Chat and session tags apply outside projects**

Chat and session tags determine the value only for usage that happens outside a claude.ai project. In a Usage and Cost Analytics API report that includes them, such usage counts toward the value on its own chat, Claude Code session or Cowork session. Usage inside a project counts toward the project's value. Reports of this kind are a beta feature for eligible Claude Enterprise organizations.